December 21, 2027 is the earliest date on which Claude Opus 5.6 could be retired, so an application built on it can plan for at least that long. The year of availability counts from the launch on December 21, 2026. The model that these two dates belong to carries the status Active (latest) and the Claude API ID `claude-opus-5-6`.